**I added the Teable plugin to Claude and my table has AI fields. So Claude is now the one filling them in, right?**

No. Teable's plugin listing in the Claude marketplace says that AI fields run on AI models that Teable operates. The same holds for routines, for App Builder, and for the AI steps inside apps and automations. In the listing's words, "Teable's models, not Claude, write those results." Claude's part is working with your Teable project through the plugin, such as browsing tables, editing records or running read-only SQL. When an AI field or an automation's AI step produces text, that text comes from a model on Teable's side.